The claude-automation-recommender skills reference, in the claude-code-setup plugin for Claude Code, includes a quick-reference table that links codebase signals to skills from official plugins. Building plugins points to skill-development from plugin-dev. Git commits point to commit from commit-commands. React, Vue or Angular point to frontend-design from the frontend-design plugin. Automation rules point to writing-rules from hookify, and feature planning points to feature-dev from the feature-dev plugin.